**Q: I want to trust a folder manually in `~/.claude.json`, but I'm unsure which path Claude Code expects. Do I have to guess?**

You don't. The key has the form `projects["<path>"].hasTrustDialogAccepted`, and Claude Code prints the exact one when it skips something because the folder is untrusted. Look in one of three places:

- the debug log line for a skipped subagent hook or a skipped inline MCP server
- the stderr warning for skipped allow rules
- the `headersHelper not run` line for a skipped helper on a `.mcp.json` server

Set that key to `true` in `~/.claude.json`. The path is the repository root when the project is in a repository, and the folder itself outside one.